The `error` object on a failed deployment run in Claude Managed Agents (beta) explains why a scheduled deployment's session creation was rejected. Its `type` names the cause, with `environment_archived_error`, `agent_archived_error` and `session_rate_limited_error` as examples, and its `message` gives a readable description. On such a run, `session_id` is `null`. This excerpt shows the relevant fields:

```json
{
  "session_id": null,
  "error": {
    "type": "environment_archived_error",
    "message": "environment `env_01abc` is archived"
  }
}
```